Teams that wanted concrete steps for securing their own AI agents were the audience for a one-hour Anthropic session set for 11:00 AM to 12:00 PM PT on January 20, 2027. John Lopus and Liam Plambeck were to begin with how Anthropic handles agent security in its products and its internal engineering, then translate that into practices attendees could use. The webinar's title was "How Anthropic secures its agents."